A session volume is the on-disk storage behind a session's `/workspace` files in self-hosted Claude Managed Agents on Docker Compose. After a rollback to 0.16.x or earlier, the old release doesn't mount these volumes, which has two effects: earlier files are absent from `/workspace`, and newly created files exist only until the sandbox stops. The volumes themselves are still on disk, so the earlier files can be copied out of them.